A cloud administrator learns that his team's model access will go through Amazon Bedrock powered by Mantle. Developers are asking whether Claude Code can use that route and what they have to change on their machines.

It can, starting with Claude Code 2.1.94. That release, dated April 7, 2026, added support for Amazon Bedrock powered by Mantle, switched on with one environment variable, `CLAUDE_CODE_USE_MANTLE`, set to `1`:

```bash
CLAUDE_CODE_USE_MANTLE=1 claude
```

The administrator's note to the team has two steps. Each developer first runs `claude --version` to confirm that the installed version is 2.1.94 or later. Then each one sets `CLAUDE_CODE_USE_MANTLE=1` in the environment where Claude Code is launched, either inline as shown above or in whatever shell profile the developer normally uses.